# Questions admins ask about Google sign-in for Claude Tag

**What does Claude gain from the connector?**
With Google Drive, Google Calendar, and Gmail connected to Claude Tag, Claude can read documents, spreadsheets, calendar events, and email. This works in any channel where the connector is on.

**Does Claude act as the person who asked?**
No. Claude uses its own credential for this connector, not a person's.

**Is Google sign-in the right route?**
It is the fastest one: an admin signs in with a Google account that has access to the content Claude needs. That account should be a dedicated one and not the admin's own, because the connector is shared. An organization that wants a dedicated non-human identity in Google with auditable access, or needs domain-wide delegation across its Workspace, uses a GCP service-account key instead.

**Where is the sign-in button?**
Under **Organization settings > Claude Tag > Claude's connectors**, click **Add** and select **Google Drive**, **Google Calendar**, or **Gmail**. The button matches the service: **Sign in with Google Drive**, **Sign in with Google Calendar**, or **Sign in with Gmail**. Approving Google's consent screen saves the credential.

**Which scopes should be selected?**
None can be. The connect form for Google sign-in lists the Google hosts that the connector can reach and has no scope choice.

**What then decides how much Claude can read?**
The signed-in Google account does. Whatever it can see is within the connector's reach, which is why the relevant folders and calendars need to be shared with that account in Google ahead of any test.